When a directory without any git metadata sits inside a git repository, git treats it as part of that repository's checkout. Claude Code won't adopt such a directory as a session's isolated worktree, and its refusal carries the text `git resolves its working tree to`. The same metadata-free directory is accepted if no repository encloses it. This matters for anyone writing a `WorktreeCreate` hook, the hook that supplies custom worktree creation for systems like SVN: point it at a location that lies outside every git repository.